The Operations plugin in Anthropic's knowledge-work-plugins repository defines eight connector categories, each with a placeholder that stands for the tool a user connects. The categories are Calendar, Chat, Email, ITSM, Knowledge base, Project tracker, Procurement and Office suite. Their placeholders, in the same order, are:

```
~~calendar
~~chat
~~email
~~ITSM
~~knowledge base
~~project tracker
~~procurement
~~office suite
```